# How to Check the Latest Delivery Results of a Claude API Telemetry Destination

A telemetry destination is an OTLP/HTTP endpoint that receives OpenTelemetry spans from the Claude API. These steps read one destination with curl and locate its most recent delivery results.

**1. Get the destination's ID.** The request takes one path parameter, `destination_id`. It is a string of the form `tdst_...`. Store it in a shell variable named `DESTINATION_ID`, and store your key in `ANTHROPIC_API_KEY`.

**2. Send the GET request.**

```bash
curl https://api.anthropic.com/v1/organizations/telemetry_destinations/$DESTINATION_ID \
    -H 'anthropic-version: 2026-10-21' \
    -H "Authorization: Bearer $ANTHROPIC_API_KEY"
```

The key travels as a bearer token in the `Authorization` header. The `anthropic-version` header is an optional string for this endpoint, and this command sets it to `2026-10-21`.

**3. Find `delivery_health.traces` in the 200 response.** Delivery results are nested one level below `delivery_health`, under the key `traces`:

```json
{
  "delivery_health": {
    "traces": {
      "last_error": "last_error",
      "last_error_at": "2019-12-27T18:11:19.117Z",
      "last_success_at": "2019-12-27T18:11:19.117Z"
    }
  }
}
```

The values above are placeholders, and the other fields of the response are omitted.

**4. Read the three fields.** `last_success_at` and `last_error_at` are timestamps, and `last_error` holds the error itself. Comparing the two timestamps shows whether the last success or the last error came later.

The same response also carries the destination's configuration and state, so this single call to the Retrieve a Telemetry Destination endpoint covers settings, state, and delivery results together.